The Claude for Excel pane remembers conversations per workbook. Opened in a workbook where it was used before, it reopens the most recent conversation in that workbook and shows a notice saying so; selecting New chat starts a fresh one. In a copy of the workbook, or the same workbook under another name or folder, the pane offers that conversation instead of reopening it, and selecting Continue reopens it. Chat history is stored locally in the browser and is not synced across devices.